Priya runs revenue operations at a software firm, and every quarter she loses two days to the same chore. She exports deal data, cleans up the columns, builds pivot tables and pastes the results into a document for leadership. The analysis itself gets whatever time is left over.

Claude.ai fits this job. With her CRM (the customer relationship management system where deals are tracked) connected, Claude pulls live metrics, analyzes the trends and combines them with the business context that Priya supplies. A full sales report comes out in minutes, with no manual data formatting on her side.

To use it, she connects the CRM through a connector, which is the link that lets Claude read current data from a tool. She then describes the report she needs and adds any background the CRM lacks. Claude handles the analysis and formatting.